"Seed documents" is Part 4 of the cold-start interview in Anthropic's privacy-legal plugin (claude-for-legal repository), allotted 3-4 minutes. The interviewer's script opens: "I want to see three things. They'll tell me how you actually work." The three are the company's current public privacy policy, the standard data processing agreement (DPA) template that the team pushes on customers or vendors, and one privacy impact assessment (PIA) the user is happy with.